If a workspace's API spend limit has been removed, the Compliance API activity feed at `GET /v1/compliance/activities` holds a record of the removal. That record has two optional limit identifiers, `spend_limit_id` and `tagged_spend_limit_id`, plus an optional `workspace_id` and an optional `request_source`. The activity type for a deleted workspace-level API spend limit is `workspace_spend_limit_deleted`.